An escape, as the `ncr-writeup` skill in Anthropic's Claude for Manufacturing plugin defines it, is a nonconforming part that reached a customer. The trigger comes from containment, the step that places suspect quantities of the part at a location. The moment containment puts any suspect quantity at `at_customer` or `installed_at_customer`, the escape is triggered.